Beekeepers dictate hive inspections into a phone, and Claude Opus 5.5 passes hive number, queen status and frame count to a `log_inspection` tool. The app's author used to combine `tool_choice` `{"type": "any"}`, which forces a call, with `strict: true` on the tool, and worried that dropping the first would let malformed arguments through.

That pairing applies only on models that support forced tool use, and Claude Opus 5.5 answers `any` with a 400. The two settings do separate jobs, though. With `"strict": true` left in the tool definition and `tool_choice` set to `{"type": "auto"}`, the arguments stay valid against the tool's schema when `stop_reason` is `tool_use`.

The app therefore runs the tool only on that stop reason, since another stop such as `max_tokens` can cut the input off. It also names the tool in the prompt and retries when no call arrives.